# Worked example: a price cut past the limit in the ACME Mobile portal

The telecom example in Anthropic's anthropics/commerce-agents repository has a merchant portal for ACME Mobile, a demo carrier with fixture data. The portal reads churn, shows the subscriber base per plan, and stages plan price moves that say how many lines they touch. Its README suggests this prompt in a fresh session:

> Cut the Plus 15GB plan to $39 to stop the churn. Show me what it touches.

**What the README counts as a good answer.** The agent reads the pricing context first. In the fixture data, $39 is a 22% move, which is past the per-change limit, so the change is not staged. The answer offers two alternatives: $40 as the nearest permanent price, or $39 as a date-bound promotion. It also gives the lines and the per-line margin that the plan carries.

**How staged changes carry the line count.** The merchant backend is `MockTelecomMerchant` in `api/mock_merchant.py`, a `MerchantBackend` over the storefront's `MockTelecom`. It treats a plan's `stock` as the plan's active lines. Both `stage_price_update` and `stage_promotion` place those lines in `guardrail_notes`. A restock staged against a plan raises `ChangeNotApplicable`.

**What happens after a change is staged.** A staged change appears on a preview card, and by default the card's button applies it. With `MERCHANT_REQUIRE_HOST_APPROVAL=0` set, an approval typed in chat can apply it. Once applied, the change writes back to the storefront.